A single Messages call in Go may need two adjustments at once: a header value that differs from the client's, and a body field that isn't documented. The Anthropic Go SDK allows several request options on the same call, so both fit. Supplying the header name again replaces the client's value for this request, and an sjson path such as `some.json.path` says where the extra field goes. The options involved are `option.WithHeader` and `option.WithJSONSet`.

```go
// The client was created with X-Some-Header set to "custom_header_info".
message, err := client.Messages.New(
	context.TODO(),
	params, // anthropic.MessageNewParams
	option.WithHeader("X-Some-Header", "some_other_custom_header_info"),
	option.WithJSONSet("some.json.path", map[string]string{"my": "object"}),
)
```